The overall score for a Claude-powered plumbing-parts finder has crept up over four rounds, yet a developer suspects that questions about old fittings got worse. She starts writing a script to average each case's results round by round.

That table already exists in the layout of the eval hill-climbing loop for Claude apps (`/claude-api hillclimb`). The file `trajectory/scores.tsv`, inside the working directory (`.claude/hillclimb/<flow>/` by default), gives each case's mean on the primary metric with one column per round. Following one case across the columns shows whether it rose, fell or stayed flat.

The file is derived, so nobody fills it in by hand. The report builder generates it, and both the full builder and the lite builder do so. It covers the primary metric only; other grades remain in each round's `results.jsonl`.